Enterprise Admin API keys on Claude Platform can sometimes do what an access token can't: read a flagged message that was sent with a user profile. The ability is limited to some of these keys and some organizations. It applies to message reads in the Safety Cases API, the beta part of the Compliance API for listing, reading and responding to the Safety Cases that Anthropic sends.